# Questions and Answers: Patent Mode of the Infringement-Triage Skill

These answers concern utility patents in the infringement-triage skill of the ip-legal plugin, published in Anthropic's claude-for-legal repository.

**What does patent mode produce?**
It produces claim charts, element flags and defense flags, and it routes the matter to patent counsel. The full output structure is borrowed from the plugin's freedom-to-operate skill, `fto-triage`. The change is that "accused product" replaces "own product."

**How are damages handled?**
They are treated as a posture to lay out. The skill lists lost profits versus reasonable royalty, with the Georgia-Pacific factors attached to the royalty, together with marking, pre-suit notice and willfulness.

**Can reading the triage have legal consequences?**
The skill warns that it may. Reading the triage "may factor into willfulness," and users are referred to the willfulness note in the FTO skill.

**The product is sold in Germany. What differs there?**
The skill notes German utility models, called Gebrauchsmuster, and proceedings in which validity and infringement are bifurcated. For the doctrine of equivalents (DOE), it points to the Schneidmesser/Kunststoffrohrteil questions.

**What about China and Japan?**
Both have utility models, which in China are called shiyong xinxing. China has CNIPA examination and different claim construction, whereas Japan has JPO examination and a narrower DOE.

**Is the European unified patent court covered?**
It is mentioned as a distinct system, with UPC procedure as of 2023.

**Will the triage decide infringement in those systems?**
No. It never concludes in any jurisdiction, and for non-US systems the skill has Claude state that infringement and validity calls require jurisdiction-specific review.